Enrollment in Claude centralized management (beta on Enterprise plans) starts at admin.claude.com, and an eligible admin of any child organization can begin it. Eligible admins are the Primary Owner of a Claude Enterprise or Team organization and the Admins of a Console organization. Enrollment can't be undone, and it can complete as soon as someone starts setup: if that person administers every organization under the parent, the parent organization is enrolled immediately.